**The `files` volume in a Compose stack**

The `files` volume stores file contents for the Files API (preview) when self-hosted Claude Managed Agents runs on Docker Compose. Confirm that the host has 1 GiB of spare memory, then put this in `compose.config.yaml`:

```yaml
files:
  store: {backend: directory, directory: {path: /srv/files}}
```

Be careful with `docker compose down -v`, which deletes the volume together with every file inside it.